**From screening survivors to finalists**

Any mix of Claude model, effort and thinking that gets through the subset screening is given the whole eval. Two leaders are then picked: the top performer inside the per-task cost limit and, if not the same one, the top performer costing no more than the workload does today. Candidates that the timing test can't distinguish from either leader advance too. In a measured latency search on the Claude API, these are the configurations carried forward, on which sets of other changes are tried.